**`stop_reason` and blank summaries (Claude Opus 5.6, Claude Sonnet 5.6)**

`stop_reason`, the stop reason on a Claude API response, helps explain an empty thinking block from Claude Opus 5.6 or Claude Sonnet 5.6 when `display` in `thinking` is `"summarized"`. It reveals whether the reasoning was cut off by a refusal or by the output limit, which appears as `max_tokens`. Neither has to be the cause, because these two models can also return an empty block in a response that finishes normally.